By week six, a marathon coaching app has a long chat with each runner. Its developer writes a function that condenses the first five weeks into a paragraph and keeps the recent turns word for word. The next request to Claude Sonnet 5.5 gets a 400 error.

Claude Sonnet 5.5 has preserved thinking, and the thinking in a turn depends on what came before it. Once the app's own code summarizes or cuts older turns, the messages that a kept turn's thinking followed are gone. That thinking fails the Claude API's prefix check, even though the kept turn itself was never edited.

The developer has two options. One is to remove the thinking from the kept turns. The other is to send `"drop_block"`, which relies on `thinking.block_binding` and the `thinking-binding-controls-2026-08-01` beta in the `anthropic-beta` header. Either way, Claude still reads those turns without their thinking.